No single page from `/v1/compliance/activities` can be requested at a size above 5,000, which is the ceiling on `limit` for the Compliance API Activity Feed on Claude Platform. Reading beyond one page relies on a position marker from a previous response. A client passes that string back without parsing it, because Activity Feed cursors are opaque values, whichever consumption pattern the client follows.